A university admissions assistant makes two Claude requests per question. One carries the program description from the page the applicant is viewing, the other carries tuition figures fetched by a lookup tool, and custom code stitches the two answers and their references together.

A single conversation on the Claude Messages API can handle both. `search_result` blocks, which hold citable content with a `source` and `title`, may sit directly in a user message and may also come back inside a `tool_result`, in the same conversation. `claude-opus-5-6` cites from either place, and one answer can cite the program description and the tuition record together.

Two rules apply. Citations must be enabled on all search results in the request or on none, since mixed settings cause an error. A `tool_result` containing a `search_result` can contain no other block types. Managed Agents differs: it accepts search results only in tool results.